You find that data retention can't be turned off in one of your Claude Platform workspaces. Check whether someone attached an encryption key that your organization manages, because turning retention off is ruled out from that point on. The way back to no retention is a newly created workspace that takes over the traffic. This restriction applies to a workspace with a customer-managed encryption key (CMEK) attached.